**I need to find every plugin that ships hooks or command-line tools and show what each one does. Is that in the plugin object?**

Finding them is; explaining them is not. In the Claude Enterprise Plugins API, `components` lists the served version's contents as `{"type", "name", "description"}` entries, so you can match on `type` being `hook` or `cli`. A hook's `name` is the event it runs on, a CLI's is the executable's name, and an MCP server's is its key in the manifest. For those three types, `description` is always `null`.

Entries come ordered by type (`skill`, `mcp_server`, `command`, `agent`, `hook`, `cli`) and then by name. The whole field is `null` when components were not recorded, so that case tells you nothing about hooks.